Adding a route or adjusting a setting on a Claude Enterprise MCP tunnel is done by applying a change to the stack. Ask two questions beforehand: is the install managed with Helm, and must it run at the tunnel client limit? When both answers are yes, one more adjustment is needed for deploying such changes, which is to change the rollout strategy.